**Two questions to ask about any managed agent**

Who can write the text this agent reads, and what can the agent do afterward? For Claude Managed Agents (beta), the first question is whether anyone outside your team authors webpages, search results, tickets, emails, repository files, uploads, MCP results, relayed end-user messages, or text inside custom tool results. That material is called untrusted input. The second is whether the agent holds `bash`, `write`, `edit`, `web_fetch`, `web_search`, an MCP or custom tool that writes or sends data, or any tool using a credential. Those are called powerful tools, and untrusted input can instruct the agent to use them.